`client.Messages.New(context.Background(), anthropic.MessageNewParams{...})` makes a basic message request in the Claude API Go SDK. It takes a context and the request parameters, and it returns two values, `response` and `err`. In the basic pattern the error is handled first, with `log.Fatal(err)`, before any code touches the response.

```go
response, err := client.Messages.New(context.Background(), anthropic.MessageNewParams{
    Model:     "claude-opus-5-6",
    MaxTokens: 16000,
    Messages: []anthropic.MessageParam{
        anthropic.NewUserMessage(anthropic.NewTextBlock("What is the capital of Japan?")),
    },
})
if err != nil {
    log.Fatal(err)
}
```